A furniture retailer thinks his sales bot pushes the premium sofas too hard, and he wants to soften its tone. He does not want real shoppers to be the ones who discover that an edit made it worse.

The MyChatBot connector for Claude gives him two checks. He can rehearse a change in a private test chat, talking to the MyChatBot sales agent himself to see how it now responds. Every change to the agent's instructions also appears on a before/after card, showing the old version next to the new one, and he approves it there before a customer ever sees it. He tries the gentler wording in the test chat, compares it on the card, and approves it once it reads right.